**Could someone show the whole PHP call, every argument, for starting a Managed Agents session with a GitHub repo attached? I have my agent, environment and vault IDs ready.**

With those three objects in place, a single call to `$client->beta->sessions->create` in the Anthropic PHP SDK does it:

```php
$session = $client->beta->sessions->create(
    agent: $agent->id,
    environmentID: $environment->id,
    asyncTools: ['type' => 'enabled'],
    vaultIDs: [$vault->id],
    resources: [
        [
            'type' => 'github_repository',
            'url' => 'https://github.com/org/repo',
            'mount_path' => '/workspace/repo',
            'authorization_token' => 'ghp_your_github_token',
        ],
    ],
);
```

In Claude Managed Agents, `agent` and `environmentID` refer to objects that already exist. `vaultIDs` attaches the vault, the credential store that holds the GitHub MCP credential. The `resources` entry of type `github_repository` mounts the repository, using its `url`, `mount_path` and `authorization_token`.